**Worked example: taking two models through the ZDR checks on Amazon Bedrock**

A company is preparing an AWS account so that it can offer zero data retention (ZDR) to eligible end customers, the businesses that use its product. The account has opted in to AWS's ZDR program, doesn't serve Claude Fable, and isn't set up for Enterprise Frontier Safeguards. It uses two models. The goal is the retention mode `none`, under which Amazon Bedrock blocks any model that would store requests or responses.

For each model, the engineer sends the request under "Check a model's effective mode and allowed modes" in AWS's data retention guide. That request exists only on the `bedrock-mantle` endpoint.

The first model comes back with `none` in `allowed_modes`, so the account can use it with ZDR. Had `none` been absent, she would have left the mode unchanged and contacted the Anthropic account team.

The second model isn't found. That leaves the question open, because Amazon Bedrock might offer the model only on `bedrock-runtime`. She lists it for a test once the mode is set.

Before changing anything, she writes down the current mode so that she can restore it. On `bedrock-runtime`, this command shows it:

```bash
aws bedrock get-account-data-retention --region us-east-1
```

With the mode now set to `none`, she sends a test request to the second model. An answer from Amazon Bedrock means that the account can use that model with ZDR. A `ValidationException` about the retention mode means that she sets the recorded mode again and contacts the Anthropic account team. She repeats this procedure in each AWS region that the company uses.